Intellectual property and the full software development lifecycle are the two fields covered in an Anthropic webinar about products built on Claude. Solve Intelligence and Blitzy are the two companies featured, and their founders and product leaders explain how Claude drives the AI experiences that their products offer. The webinar, available on demand, is called "Building Products on Claude Opus 4.7."